**Which `ref` values does marketplace validation accept?**

*Is `feature/new+tools` a legal `ref`? What about `HEAD~1`? Claude Enterprise Plugins API, Python SDK.*

The first passes and the second gets a `400`, because `~` isn't permitted. On `validate_repository`, `ref` is a branch name or a full 40-character commit SHA. It may use only ASCII letters, digits, `.`, `_`, `-`, `+`, and `/`. An empty value, one over 255 characters, or one containing `..` also returns `400`.

Passing that check doesn't prove the branch exists. If the repository has no such branch, the call still succeeds, and the report carries `valid: false` with a `manifest_error` saying the branch was not found.

```python
client = anthropic.Anthropic()

report = client.organization.plugin_marketplaces.validate_repository(
    repository_url="https://github.com/example-org/claude-plugins",
    ref="feature/new+tools",
)
print(f"valid: {str(report.valid).lower()}")
```